# Handoff letter: where EFS lives when some customer traffic contains PHI

To the engineer taking over the Enterprise Frontier Safeguards (EFS) rollout,

You asked how a company that offers EFS to its customers on Claude Platform should arrange things when part of its customers' traffic includes protected health information (PHI). The way to keep PHI out of EFS is to split customers' traffic across two organizations.

The current organization stays as it is: it goes on carrying the traffic with PHI, and it never gets EFS as part of this arrangement. A second organization takes the traffic without PHI. That second one is set to **Customer use**. Don't confuse it with the internal organization, from which it is separate.

Getting the second organization depends on what the Verification Portal shows. If the portal offers an organization for customer use, create or link it there. If it doesn't, ask the Anthropic account team. Accept the terms first, and only then set up EFS and onboard customers, doing both in the second organization.

You will meet the term "onboarding calls." It means the user profile calls and the eligibility list calls that onboard a customer. They accept a credential for any workspace in the organization that carries the customers' traffic, so no particular workspace has to be singled out for them. Since onboarding happens in the second organization under this arrangement, use a credential for one of that organization's workspaces.

In order, then: obtain the second organization, accept the terms, set up EFS, onboard customers.